A fivefold expansion of context was the headline of an Anthropic announcement dated August 12, 2025. The new ceiling was 1 million tokens, five times the size of the previous context window, which is the amount of input a model can take in for one request. The model that received this 1M token limit on the Anthropic API was Claude Sonnet 4.